**Q: I upgraded our Claude apps gateway so I could set `userPluginMarketplacesEnabled` and `userPluginUploadsEnabled`. Is the server upgrade all it takes?**

There are two requirements, and the server is one of them. To use those keys in a managed policy's `desktop` block in `gateway.yaml`, the gateway server needs Claude Code v2.1.260 or later, and members' machines need Claude Desktop 1.37937.0 or later. Update Claude Desktop for your members before you rely on either setting.

The same check applies to other `desktop` keys. Claude Desktop's managed configuration reference lists the release that first reads each key, so compare that against what your members have installed.